The plugin-settings parsing reference in the plugin-dev toolkit treats boolean and numeric fields of `.claude/plugin-name.local.md` frontmatter differently after extracting them with `grep` and `sed`. A boolean is tested by string comparison with `"true"`. A numeric field is checked against the regex `^[0-9]+$` first, and only then compared with an operator such as `-gt`. `FRONTMATTER` is the extracted YAML block.

```bash
ENABLED=$(echo "$FRONTMATTER" | grep '^enabled:' | sed 's/enabled: *//')
if [[ "$ENABLED" == "true" ]]; then
  # Enabled
fi

MAX=$(echo "$FRONTMATTER" | grep '^max_value:' | sed 's/max_value: *//')
if [[ "$MAX" =~ ^[0-9]+$ ]]; then
  if [[ $MAX -gt 100 ]]; then
    # Too large
  fi
fi
```